An online school's course-operations agent files tasks in Linear. Its developer considers telling the agent the token in a first message and asking it to add the header itself on each call.

Claude Managed Agents has exactly one way to authenticate an MCP (Model Context Protocol) server: an MCP credential in a vault, the credential store that Anthropic manages. The agent declares the server with no auth field:

```json
{
  "mcp_servers": [
    { "type": "url", "name": "linear", "url": "https://mcp.linear.app/mcp" }
  ],
  "tools": [
    { "type": "mcp_toolset", "mcp_server_name": "linear" }
  ]
}
```

The credential, of type `mcp_oauth` or `static_bearer`, is keyed by `mcp_server_url`, which here would be `https://mcp.linear.app/mcp`. With the vault attached through `vault_ids` at session creation, the token is injected automatically whenever the agent connects to a server at that URL.